**A card in the conversation in place of an MCP App view**

Claude sometimes displays a card where an MCP App's rendered UI (its view) would otherwise sit inline. Opening the view from that card leads to the side panel, with full screen as the fallback where the panel can't open. At the time Claude calls the tool, it also attempts to put the view in the side panel with no click from the user. A view gets this behavior by declaring `fullscreen` and leaving `inline` out of `availableDisplayModes`, as in this TypeScript for the MCP Apps SDK:

```ts
const app = new App(
  { name: "example-app", version: "1.0.0" },
  { availableDisplayModes: ["fullscreen"] }
);
```